Notion's agent orchestration serves both engineering and non-technical teams, according to Anthropic's case study. Engineering teams use it for prototyping: a product manager records a meeting note, Notion transcribes it into action items, and Claude writes the code. For non-technical teams, Claude generates client deliverables such as presentations, brand strategy decks and sample websites. Supported artifact formats include code, PowerPoints, PDFs and websites.